**Q: Checking my understanding: after Act 2 of the research-desk workshop, the head of research is still the same agent I said hello to in Act 1?**

Yes. Agents in Claude Managed Agents are versioned, so this workshop in Anthropic's cwc-workshops repository updates the head-of-research agent rather than replacing it. In Act 1 the agent is nothing but a system prompt. When you staff the desk in Act 2, it gains its full prompt and the dispatch tool, `dispatch_analysts`, as a new version of that same agent. To see the change, follow the link from the Setup tab, open the head of research in the Claude Console and look at its new version.